Review findings that show up in the terminal when you expected them on a GitLab merge request can mean GitLab's `glab` CLI is missing, because printing them there is Claude's fallback when `glab` isn't installed. Claude Code v2.1.257 or later relies on that CLI to post findings to a merge request. The command that triggers the posting is `/code-review` with the `--comment` flag, and on GitLab the findings are posted as one note.